# Troubleshooting: unexpected `404` responses from the Claude Tag API

These entries cover the Claude Tag API (beta, Claude Enterprise organizations only), where set-up Slack channels have `slch_` IDs and set-up workspaces have `slws_` IDs. "Set up" means that Claude Tag holds a settings record.

**An ID that worked before now fails.** The ID may have changed, which has only two possible causes. The channel or workspace was removed and set up again, or a person repeated a channel's setup in claude.ai with read-only mode off and the record was replaced. You can rule out replacement if the channel was set up with settings, or if anyone later stored a setting or attached a Claude Tag Bundle. A code channel's starting model doesn't rule it out, and neither does a reply mode chosen in Slack, even one that appears in a read.

**A workspace in your Enterprise Grid can't be found.** A Grid groups a company's Slack workspaces. During an active Grid connection, your organization owns every workspace in it that no other organization has connected. A workspace owned only this way may not be set up yet. Until it is, three requests return `404`: filtering List Slack Workspaces by its Slack ID, listing its channels, and looking up one of its channels that isn't set up. Set Up Slack Channel still works there, and it also sets up the workspace with no settings.

**A setting's source can't be retrieved.** A channel stored under the Grid's Slack ID inherits settings that an owner stored on the Grid. The source of those settings is labeled `slack_workspace`, yet Get Slack Workspace returns `404` for its ID. The Grid itself isn't a resource of the API. View those settings in claude.ai.